**New to this, sorry! I typed my tester's email with capital letters, `Name@Example.com`, into the Test users box. Will that break their login? How picky is the matching?**

Capital letters are fine. The **Test users** list of a Sign in with Claude OAuth app (a beta feature set up in the Claude Console) ignores letter case, so `Name@Example.com` matches a Claude account registered as `name@example.com`.

Everything else must match the account's address exactly. Plus-style variants aren't treated as aliases: `name+test@example.com` and `name@example.com` count as two different addresses. Ask your tester which address their Claude account uses and enter that one. While the app is in testing, only listed people can sign in, so a mismatched address keeps them out.